**Can the Compliance API block uploads by sensitivity label?**

*It already reports Purview labels on Claude uploads, so I figured there's a Compliance API option to reject files with a certain label. Which one is it?*

The feature you want is elsewhere. To allow or deny uploads according to their Microsoft Purview sensitivity label (a file classification such as Confidential), use label checks in Inference hooks.

The Compliance API's part is reporting. It shows which labels a file carried at upload, through the `purview_sensitivity_labels` field in Get file metadata, in the `files` entries of Get chat messages, and in upload activities in the Activity Feed. That reporting is in beta for Claude Enterprise organizations. Use it to review what was uploaded, and use Inference hooks to decide what gets accepted.